**We never set up an Admin API key, and someone just lost a device. I'm an owner on Claude Enterprise. Am I stuck until I create one? And what if it's my own device next time?**

You can act without a key. On the Members page of claude.ai organization settings (https://claude.ai/admin-settings), owners have a **Sign out everywhere** action. It stands in for the API steps: looking the member up by email, calling `POST /v1/organizations/users/{user_id}/sign_out`, and handling that request's errors. Sign the person out of your identity provider, or disable their account there, before you use it.

The action won't work on your own account. As an owner, you end your own sessions from your account settings in claude.ai. For future API use, create a key with `write:members` and `read:members`.